**The cluster upgrade opens an outage window**

The GKE cluster upgrade marks the point from which self-hosted Claude Managed Agents sandboxes, the pods where a worker runs an agent's shell and file tools, can stop working. That risk lasts until the move from Agent Sandbox `v1alpha1` to `v1beta1` ends. Two precautions follow, in this order: rehearse the move on a staging cluster, and then carry it out while few sessions are running.